# How to check a plugin before submitting it to the Claude plugin directory

The check has three steps. The first is optional and uses Claude Code, Anthropic's command-line coding tool; the other two happen in the directory's developer portal on claude.ai.

## Step 1 (optional): check the files on your machine

If Claude Code is installed, open a terminal in the folder that contains your plugin folder and run:

```bash
claude plugin validate ./your-plugin
```

This catches syntax and schema errors before you push. A clean plugin prints `✔ Validation passed`. Any other output is a list of errors or warnings, each with its file and field. Correct them and run the command again.

## Step 2: validate in the developer portal

1. Open claude.ai/directory/manage and select **Submit new**.
2. Answer **What would you like to submit?** with **Plugin bundle**.
3. Enter your repository on the **Source** step.
4. Select **Validate**.

The portal runs all of the directory's checks against the repository and returns a report before anything has been submitted. Each finding is listed with its result, and many findings come with a fix.

## Step 3: read the report, fix and submit

Fix every finding that the report marks **Blocking** and push the changes. The report on screen describes only the commit that validation read, so pushing does not update it. On the **Source** step of the same form, select **Re-validate**. Once the new report contains no findings with the **Blocks** result, continue through the form to submit the plugin.